**Q: I get that Claude Code workflows run more agents. Do they make the results any more reliable, or is it only volume?**

It's more than volume. A dynamic workflow is a script Claude writes to orchestrate many subagents, and because the plan lives in code, the script can apply a repeatable quality pattern.

One pattern has independent agents adversarially review each other's findings before anything is reported. Another drafts a plan from several angles and weighs the drafts against each other. Either gives you a more trustworthy result than a single pass.

The bundled `/deep-research` workflow shows the idea: it cross-checks its sources, votes on each claim, and filters out claims that didn't survive. It needs the WebSearch tool. On Pro, enable workflows from the Dynamic workflows row in `/config`.